OpenAI-compatible API endpoints are not currently offered on Claude Platform on AWS, and neither is fast mode. The platform is run by Anthropic, billed through AWS Marketplace, and exposes the same API endpoints as the first-party Claude API, with full feature parity apart from a list of stated limitations. These two capabilities are on that list. Same-day availability is typical for Claude API features on this platform, but it does not extend to either of them at present.